Reading the source code of MCP Apps, browsing its examples and checking its issue tracker all happen in one place. MCP Apps is the extension that lets developers build interactive UI applications on the Model Context Protocol (MCP), and its home on GitHub is the repository named `ext-apps` under the `modelcontextprotocol` organization. The full name is `modelcontextprotocol/ext-apps`, and the address is https://github.com/modelcontextprotocol/ext-apps.